**Generally available analytics, spend limit and RBAC methods in the Anthropic C# SDK**

Analytics, spend limits and role-based access control (RBAC) received generally available methods in the Anthropic C# SDK on 2026-11-02. That release also gave External Keys and Workspaces a `user_profile_id` field. Two new session error types covered a reached tool use limit and a reached compaction limit, under the names `tool_use_limit_reached_error` and `compaction_limit_reached_error`. The version number of the release was 13.4.0.